Someone steps away from an approval prompt, and meanwhile the session is interrupted or the server archives the thread that made the call. Either event can close the call. A Claude Managed Agents (beta) client that works through custom tool calls one by one will execute the tool anyway when approval finally comes, and all other calls have been waiting throughout. Both pitfalls come from pausing for a person inside a sequential handler for `agent.custom_tool_use`.